**"Authentication failed" in an MCP Registry publishing workflow**

"Authentication failed" is an error that a GitHub Actions workflow can report while publishing an MCP server to the MCP Registry (in preview). With GitHub OIDC authentication, which needs no dedicated secret, confirm that the job grants the `id-token: write` permission:

```yaml
permissions:
  id-token: write # Required for OIDC authentication
  contents: read
```

Otherwise, check the workflow's secrets. GitHub PAT authentication reads a Personal Access Token from `MCP_GITHUB_TOKEN`, and DNS authentication reads an Ed25519 private key from `MCP_PRIVATE_KEY`.